**The Metricool Social Media Management plugin shows "Verified" in the Claude marketplace. That means Anthropic confirmed who the developer is, right?**

Yes. "Verified" is the developer tier shown on the listing for Metricool Social Media Management, and in the Claude marketplace Verified plugins are those that come from developers whose identity Anthropic has verified. For this plugin, the developer named on the listing is Metricool Software S.L. The label is a statement about the developer's identity, so read it as telling you who is behind the plugin. The plugin's own content is a set of guided skills for using Metricool in Claude through the Metricool connector.